**How do I verify that our MCP server refuses a call carrying only the vault credential?**

*We send both the credential and the agent token, and I'd like to test the case where the token is missing.*

Ask the owner of the MCP server or gateway to confirm it. With `agent_token_header`, a self-hosted Claude Managed Agents server puts the vault credential in `Authorization` and the signed token that names the agent in `Agent-Identity-Token`. Your two ways of testing both leave this case open. The `cma-server check-gateway` command sends valid and invalid tokens but no vault credential at all. A session doesn't show the rejection either. Whether the receiver turns away a vault credential that arrives without a token is therefore a question for the receiver's owner.